The new memory experience is Claude's improved version of memory from chats. It is available on all plans: Free, Pro, Max, Ultra, Team, and Enterprise. One exception applies, which is that a small number of Team and Enterprise organizations remain on the earlier version, called the legacy memory experience. The two versions show different memory settings, so your Settings pages reveal which one you have.